**Search, metadata and Bundle endpoints in the fhir-developer skill**

Beyond create, read, update and delete, the fhir-developer skill in Anthropic's Claude for Healthcare plugin lists three more FHIR endpoints. Search runs against a resource type with query parameters and returns a Bundle resource whose `type` is `"searchset"`. The metadata path returns the CapabilityStatement resource, and a POST to the root submits a Bundle as a transaction or batch:

```
GET    /[ResourceType]?param=value  # Search (returns Bundle)
GET    /metadata                    # CapabilityStatement
POST   /                            # Bundle transaction/batch
```